**Q: I've just been handed our Claude Cowork rollout and I don't know where to begin. Does Anthropic keep the admin material in one place?**

Yes. Claude Academy has a page called "Set up and govern Cowork" at academy.claude.com/products/cowork/setup. It collects what an organization's rollout team needs to set up, govern, and roll out Claude Cowork. It opens with a setup checklist for planning the rollout, continues with resources for training your team (a champion program, an enablement program, Anthropic courses, and AI Fluency behaviors), and ends with a reference list of Help Center articles and guides on deployment, access controls, spending, monitoring, security, and customer examples.